`window.zoomCampaignSdk` being undefined is the symptom that the Zoom plugin's Virtual Agent troubleshooting guide lists under "SDK Not Ready". The guide, part of the Zoom plugin for Claude in Anthropic's knowledge-work-plugins repository, gives a two-part fix. Logic should be registered only after the `zoomCampaignSdk:ready` event, and `waitForReady()` is the preferred approach when it is available.